**I keep my dotfiles in git and don't want to commit a login by accident. Where does Anthropic's `ant` CLI put what it saves at sign-in?**

Look under `$ANTHROPIC_CONFIG_DIR`, the configuration directory. Its default location depends on your operating system, so the path can differ between the machines that share your dotfiles.

The CLI stores each sign-in under a profile, and the file names follow the profile name. Signing in writes the credentials to `credentials/<profile>.json`. A profile's first sign-in also creates `configs/<profile>.json`. For example:

```bash
ant auth login --profile personal
```

If that is the first sign-in for `personal`, you end up with `credentials/personal.json` and `configs/personal.json`. The file in `credentials/` is the one that holds the login.